In Viktor's support console, Claude sometimes asks an operator whether to go ahead with a cleanup, and the operator types only "yes". Viktor wants the automatic safety review to understand what that one word agrees to.

His console is built on the Claude Agent SDK for TypeScript and runs in auto mode, the permission mode with a safety check on actions. Release 0.3.337 changed auto mode to read a message sent with the following marker together with the question from Claude that it answers:

```ts
origin: { kind: 'human' }
```

Viktor sets this origin on the operator's typed replies. It should be set only on text that a person typed, so the messages that his console generates itself, such as canned follow-ups and script output, go without it.